**Running more than one task at once**

A person with a report to research and a spreadsheet to build doesn't have to wait for Claude to finish the first before starting the second, because multiple tasks can run simultaneously. That ability is part of the unified Claude experience, the shared chat and Claude Cowork conversation on Pro, Max, and Ultra plans and on Team and Enterprise plans that have **Chat and Cowork unified** enabled.